**I'm a backend engineer, not a clinician. Which part of Claude for Healthcare helps me build FHIR APIs?**

Use the `fhir-developer` skill. Anthropic's Claude for Healthcare plugin lists it for a general audience rather than for payers, providers or pharma, and it covers FHIR API development in three areas: R4 resources, SMART authorization and endpoint patterns. Don't confuse it with the similarly named `fhir` skill, which is for providers and connects to an electronic health record system's FHIR R4 endpoint to pull a patient's chart and notes. The `fhir-developer` skill is the development guide for building healthcare endpoints. Like the rest of the plugin, it is experimental and under active development.